The reg-gap-analysis skill belongs to the ai-governance-legal plugin in Anthropic's GitHub repository anthropics/claude-for-legal. It takes a new AI regulation or piece of guidance and diffs it against an organization's current AI governance posture, meaning it compares what the rule requires with what the organization already does. From that comparison it surfaces the gaps, ranks them by priority, and produces a remediation plan with owners and deadlines. Like every output of the plugin, the result is a draft for attorney review and not a legal conclusion.